**Rebuilding history by hand versus keeping one list**

Writing out the conversation array literally inside each request works for a single Claude API tool exchange, where there are only three messages. With repeated tool calls, every later request should include the complete prior context: the user's request, Claude's earlier turns and the tool results already returned. The way to get that in Python is to hold one list for the whole run, add to its end after each step, and send it unchanged as the `messages` argument.

```python
response = client.messages.create(
    model="claude-opus-5-6",
    max_tokens=1024,
    tools=tools,  # your tool definitions
    messages=messages,  # the same running list on every call
)
```